**How Claude Code treats paths in `CLAUDE_CODE_PLUGIN_DIRS`**

The `CLAUDE_CODE_PLUGIN_DIRS` environment variable, available in Claude Code v2.1.280 or later, lists absolute paths to plugins. Each listed path is handled exactly as a path given to the `--plugin-dir` flag would be, which means the plugin loads for one session without being installed. The variable doesn't replace the flag. With the variable set, this command loads `my-first-plugin` as well as every plugin the variable names:

```bash
claude --plugin-dir ./my-first-plugin
```

Managed settings can turn off either mechanism.